**The MCP server I'm adding to our Claude Enterprise tunnel speaks HTTPS internally. How do I get the tunnel proxy to trust its certificate?**

An `https://` route needs one of two proxy settings, chosen by which certificate authority (CA) issued the certificate.

If the CA is public, or you added it to the proxy's image, set `upstream.tls.include_system_cas` to `true`:

```yaml
upstream:
  tls:
    include_system_cas: true
```

For any other private CA, point `upstream.tls.ca_file` at a bundle containing that CA, and mount the bundle in the proxy's container. All routes share these settings, so leave in place every CA the bundle already holds.

Make the change under `gateway.config` in your chart values, or in `config/mcp-proxy.yaml` on Docker Compose, reusing any `upstream` key that exists.